Priya staffs the help desk at a logistics company. An analyst writes in to say that his Windows laptop took its Microsoft 365 update, and now the Claude panel in Excel shows none of his past conversations. The skills he uploaded are gone from view too, and he wonders whether he deleted something by accident.

The symptom matches a known problem with the Claude add-in used by Claude for Excel. After the September and October 2026 Microsoft 365 updates on Windows, some users found their chat history and uploaded skills missing in the add-in. It was reported for some users rather than all, and Anthropic said that it was working with Microsoft to solve the issue. Priya can check whether the laptop received one of those two updates and tell the analyst about the known issue.